**Our engineers' internal Claude tools share an AWS account with customer traffic. After the Bedrock ZDR opt-in, those internal calls just keep standard retention, right?**

No. On Amazon Bedrock, zero data retention (ZDR) applies to a whole AWS account. Once you opt an account in, ZDR covers everything that the account sends to the models in AWS's program, and that would include your internal tools.

The fix is a second AWS account that you don't opt in. Two kinds of traffic belong there: your company's own usage, and requests from end customers who aren't eligible for ZDR. Order matters as well. Check and mark your eligible end customers, move everyone else's traffic out, and opt in only after all ineligible traffic has left the account.